**Saving tool results before they are cleared**

An agent on Claude Opus 5.6 has to save the tool results it will need later without waiting for a notice that they are about to be removed. Agents built on Claude Opus 5.5 may have depended on such a notice, because that model is warned ahead of the clearing and Claude Opus 5.6 is not. The feature that removes old tool results from the conversation is context editing, currently in beta.